Naledi switched on her telecom company's own Claude Code add-on for everyone, then blocked employees' add-ons. To her surprise, the company's add-on got blocked too.

Her add-on is a mod, a plugin that runs code inside Claude Code. A plugin enabled in managed `enabledPlugins` can still count as a user's, as a directory plugin does when it misses a condition, such as an absolute marketplace path or a relative plugin path. Claude Code then treats it this way:

- Its mod runs among users' mods.
- The ordering lists `prependPlugins` and `appendPlugins` skip it.
- `allowManagedModsOnly`, which refuses users' mods, refuses it.
- `allowManagedHooksOnly`, a wider setting, keeps it from loading.

To see why, Naledi starts `claude --debug` on an affected machine and searches the debug log for a line that starts with the plugin's id, such as `acme-guard@acme-tools`, and `is enabled by managed settings, but`.